Tired of adding a header to her test scripts, Mei considers switching off the token check on her local MCP Inspector (v2). A coworker's config also has the same setting written as `false`, and she wonders whether its mere presence disables anything.

The variable is `DANGEROUSLY_OMIT_AUTH`. Only `true` or `1` turn authentication off; any other value, `false` included, leaves it on, so her coworker is still protected.

```
DANGEROUSLY_OMIT_AUTH=true
```

With that setting the guard is gone completely. Anything that can reach the port can then spawn processes as Mei and use any OAuth token the Inspector holds. It must never be paired with a non-loopback bind. Sending `x-mcp-remote-auth: Bearer <token>` from her scripts keeps the protection in place.